Reading a session's cumulative consumption in Claude Managed Agents does not require catching a `session.usage` event, since identical totals are stored on the session object itself. For a view of a single thread, that thread exposes its own cost as `list_cost` and its own active time as `active_seconds`. On both the session object and each thread, the field that holds these values is called `usage`.